**Q: How do I read my org's compliance settings through the Claude API?**

Send a `GET` request to `/v1/organizations/compliance_settings`. Anthropic's API reference calls this operation Get Compliance Settings, and its job is to retrieve the Compliance Settings of your organization.

```
GET /v1/organizations/compliance_settings
```

The operation belongs to the Claude API's beta organization endpoints, so the reference documents it in the beta part of the API. Note that the path contains no identifier segment: it is `organizations` in the plural, followed directly by `compliance_settings`, written with an underscore.